The Google Drive connector is an optional addition for a competitive heuristic audit in Claude Cowork, the task in which Claude scores competitor flows against usability heuristics. When connected, it does two things: Claude can read the folder of competitor docs, and Claude can write the teardown back as a shareable Doc. The audit can be run without it.